**Which common Claude Code tasks need configuration**

Fixing a failing test, understanding unfamiliar code, finding where a behavior lives, triaging a stack trace, and writing tests all work in Claude Code without any configuration. In fact, nine of the ten common developer use cases listed in the Claude Help Center need none. The single exception is working an issue from a tracker end to end, known as issue-tracker integration, which depends on a one-time setup of a connector built on MCP, an open standard.